Real-estate agents dictate property details to a listing tool, which turns them into structured records over many turns. Its hand-written loop has a single recovery rule: start over when the server answers 404. Occasionally a reply never fits the required record format.

The tool uses message threads, the Claude Messages API beta (header `message-threads-2026-08-12` on every request) that holds a conversation server-side. Output that never matches its schema shows up as `stop_reason: "schema_enforcement_failed"`, or as an `error` event on a stream. The API might not store such a response, although the SDK's thread helper can keep it.

A hand-written loop that uses a schema or strict tools should act on that signal directly and not wait for a 404. Leave the failed response out of the local conversation history, then send that history with `system`, `tools` and `"thread": {"type": "create"}` to begin a new thread.